The Zoom Video SDK UI Toolkit has four prerequisites in the Zoom plugin's `ui-toolkit/web` skill. First come Zoom Video SDK credentials, obtained from the Zoom Marketplace. Second is a React version compatible with the installed UI Toolkit package, found by checking its peer dependencies; React 18 is common. Third is server-side JWT generation, with the SDK secret never exposed. The fourth is a modern browser with WebRTC support.